A grant writer at a nonprofit wants a dashboard line that says "draft finished, now being checked." Tomás, the volunteer developer helping her, has been guessing that moment by watching for file writes, which tells him a file changed but not that the agent has handed it over.

The session runs on Claude Managed Agents (beta) with an Outcome, meaning a writer agent produces the artifact and a grader agent checks it against a rubric. The event `span.outcome_evaluation_start` marks the handoff: the writer has finished a draft or a revision, and the grader begins evaluating. In the Anthropic Python SDK, inside the loop over the session's event stream, Tomás writes:

```python
if ev.type == "span.outcome_evaluation_start":
    print("writer · " + ("draft" if iters == 0 else f"revision {iters}"))
```

The variable `iters` is his own count of finished grading passes, so zero means the first draft and later values label revisions.